**A grant-application drafter goes quiet after a model swap**

Staff at a small nonprofit draft grant applications with a tool built on the Claude API. While Claude worked, the screen showed short notes on how the job was going. The developer then pointed the tool at a different Claude model, the notes disappeared, and she spent an afternoon hunting for a bug in her display code.

Those notes are progress updates, part of Claude's thinking feature, and only some Claude models write them. The model named in the request determines whether a response contains any, so the model is the first thing to check when they vanish. She should confirm whether the new model is one that writes progress updates, which the Progress updates reference on Claude Platform covers, and give the screen a fallback for responses that carry none.